A stage manager approves an agent's changes to lighting-cue files from a small terminal program, typing y or n. Its developer needs to know what to send for each keystroke.

Claude Managed Agents takes the answer as a `user.tool_confirmation` event. `tool_use_id` is the event ID of the paused call, which begins with `sevt_` and is not a `toolu_` ID. `result` is `"allow"` or `"deny"`. A deny may add a `deny_message`, which reaches the agent as the rejected tool result.

```json
{ "type": "user.tool_confirmation", "tool_use_id": "sevt_abc123", "result": "allow" }
{ "type": "user.tool_confirmation", "tool_use_id": "sevt_def456", "result": "deny", "deny_message": "Edit the rehearsal copy instead" }
```

The program should prompt only for events whose `evaluated_permission`, the outcome of the permission check, is `"ask"`. A confirmation for any other event is rejected with a 400, including calls that the server denied under the `auto` policy.